**Q: I turned on Keep computer awake, so I can shut my laptop and the task keeps running, correct?**

No. Closing the laptop lid still puts the computer to sleep. Keep computer awake, in the Claude desktop app's Settings, only stops idle sleep while the app is open, and the display can still turn off.

A task started in the desktop app does continue after you close the window, and you can check on it or answer its questions from the web or the mobile app. When the task is working in a folder, an app, or the browser on your computer, though, that computer is part of the task. Leave it on and awake, lid open, with the desktop app open.